Two snags in Claude Platform's customer-managed encryption key (CMEK) setup share one fix. In the first, the **Encryption keys** section is absent from the Data retention page, and selecting **Organization** is the remedy. In the second, you want to attach an AWS KMS key to a workspace, an action that can't be reversed, and you must first select that workspace before picking the key under **Encryption key**. Both selections are made in the dropdown menu at the top of that Claude Console page.